**A shared CI runner injects an API key into every job**

*Our pipeline environment already defines `ANTHROPIC_API_KEY`. I'm adding a Go step that registers a bucket for EFS and giving it an admin token. Will the two clash?*

They will, and the API key wins. With both `ANTHROPIC_API_KEY` and `ANTHROPIC_AUTH_TOKEN` set, the Anthropic Go SDK sends the API key, as do the other SDKs and the `ant` CLI. Customer-owned storage requests for Enterprise Frontier Safeguards (EFS, beta) on the Admin API require an access token with the `org:admin` scope from an account with the admin role, so the API key is the wrong credential. Clear it at the top of that step:

```bash
unset ANTHROPIC_API_KEY
export ANTHROPIC_AUTH_TOKEN="<org:admin access token>"
```

Run the Go program after those two lines.